**Before and after: retiring a hand-written refusal retry**

*Before.* A Python support tool sent questions to `claude-opus-5-5` on the Claude Messages API. On a refusal it made a second call to `claude-opus-5`, a model that the team had tested, and the user waited through two round trips.

*After.* The team moved the retry into the API with server-side fallback, a beta feature:

```python
client = anthropic.Anthropic()

response = client.beta.messages.create(
    model="claude-opus-5-5",
    max_tokens=1024,
    fallbacks=[{"model": "claude-opus-5"}],
    messages=[{"role": "user", "content": "How do I prevent buffer overflows in C?"}],
    betas=["server-side-fallback-2026-07-01"],
)
print(response.model)
```

The second attempt now happens inside the same API call. The refusal retry code is gone, and the printed value tells which model answered.

*Why it fit.* The team wanted one request to produce an answer even when the first model declined, and it had a tested model ready to take over. Server-side fallback also serves teams that would rather not maintain a list of fallback models, and teams that call the API over HTTP or from a language without an SDK.

*Room to grow.* The list holds at most three models, which the API runs in order until one answers. Any addition has to be among the permitted fallback models of `claude-opus-5-5`; `claude-opus-4-8` could follow `claude-opus-5`.

*When this change would be wrong.* Had the old code chosen the substitute from app logic, such as a customer's plan, the team would have followed Anthropic's approach for retrying a refused request on another model. Client-side fallback would have been the pick if the team wanted the SDK to retry, or if its model or platform lacked server-side fallback.